Output such as `sesn_01... 125` pairs the ID of a Claude Managed Agents session with its spending cap. The number is in US cents, so this session is limited to $1.25 of list cost. In Python, given a `session` that `client.beta.sessions.create` returned with a `budget` attached, the line that produces the output is:

```python
print(session.id, session.budget.max_list_cost.amount)
```

The cap is read from the `amount` nested under the budget's `max_list_cost`. Managed Agents is a beta feature.